**Help desk log: "The portal shows a project I never entered"**

**Reported by:** Mariam, security engineer, linking a Google Cloud project to her company's Anthropic organization in Anthropic's Verification Portal for the Cyber Verification Program.

**Report:** "I typed our project ID, the project owner ran the setup, and I clicked **Verify**. The portal said the account was linked and then showed me more prompts. I answered those and clicked **Done**. Now I'm on a page with a number where I expected the ID I entered. Did I link the wrong project?"

**First reply:** Your steps were in the right order. **Verify** checks the link, any prompts that follow need to be completed, and **Done** takes you to the account's own page. The number is expected too. You identify a Google Cloud project by its project ID when you link it, but the portal lists it by project number afterward. What does the status on that page say?

**Mariam:** "It says **Linked**."

**Second reply:** That is the status of a successful link, so nothing needs fixing. Had you seen a different status or an error, the place to look would be the Linked cloud accounts troubleshooting page, which pairs what the portal displays with the fix for it.

**Mariam:** "Then we're set for the program?"

**Third reply:** One step remains. For the Cyber Verification Program, a linked AWS account or Google Cloud project still needs program access turned on. The link alone doesn't complete that, so turn on program access for this linked project next.

**Resolution:** Project linked correctly. Identifier difference explained. Program access assigned to Mariam as the open item.